Adding the bash tool or the text editor tool next to an older desktop-control tool creates no further header requirement in a Claude API request. Only the computer use tool needs the beta header, which is `computer-use-2025-11-24` for `computer_20251124` or `computer-use-2025-01-24` for `computer_20250124`. A developer who wants to look up the parameters that these two beta versions accept will find them in the beta Messages API reference.